**Q: Can I pin a Claude project I use daily?**

Yes. Claude calls this starring. A starred project appears among your starred items in the left side panel, giving you quick access from the projects and chats list that shows when you hover over the left side of your account.

There are two places to do it. On the "Projects" page, find the project, click the three dots ("..." button) in its upper right corner, and select "Star" from the menu. If you already have the project open, click the star icon in the upper right corner instead. Both routes put the project in your starred items.